`--name` and `--remote-control-session-name-prefix` control session titles in server mode of Claude Code's Remote Control, the feature that links local sessions to claude.ai/code and the Claude mobile app. `--name "My Project"` sets a custom title that appears in the session list at claude.ai/code. The prefix flag applies to auto-generated names when no explicit name is set, and it defaults to the machine's hostname, giving names like `myhost-graceful-unicorn`. Setting the environment variable `CLAUDE_REMOTE_CONTROL_SESSION_NAME_PREFIX` has the same effect as the prefix flag.

```bash
claude remote-control --name "My Project"
```